**Anthropic's Bug Bounty Program and malicious MCP servers**

Anthropic's Bug Bounty Program is where malicious Model Context Protocol (MCP) servers should be reported. Its address is anthropic.com/responsible-disclosure-policy. The channel is relevant to people who add connectors to Claude themselves, since a connector added from outside the Connectors Directory connects Claude to an unverified service.